Some developers want their own prompt to decide when an agent's work is "done", in place of the separate fast model that Claude Code's `/goal` uses to check a condition. They can get this by supplying their own `agents/evaluator.md` and writing the loop themselves around a set of ready-made primitives. The result can run in Claude Code, headless, or in the Agent SDK. This is the custom harness route described in anthropics/cwc-long-running-agents, the repo that provides those primitives.